Enumerating users first is unnecessary when exporting Claude Enterprise chats through the Compliance API. One paginated loop can gather everyone's newly created chats, chats that gained messages and chats that were deleted in claude.ai, both for a first export and for keeping it up to date. The recommended setup omits `user_ids[]` from the List chats request, which yields the default organization-wide scope, and sets the sort to `order_by=updated_at`.